**The `lastModified` annotation in MCP**

`lastModified` is one of the optional annotations, or client hints, that the Model Context Protocol (MCP) defines in specification version 2026-07-28. It indicates when a resource was last modified, and its value is a timestamp formatted according to ISO 8601:

```json
{
  "annotations": {
    "lastModified": "2025-01-12T15:00:58Z"
  }
}
```

With this value available, a client can display modification times or sort resources by recency.